**Worked example: linking a checking account, then adding a savings account**

Dana is on the Max plan in the US and has access to the Personal Finance beta in Claude. She wants to see her spending on one page.

On the web, she doesn't see "Personal Finance" in the side menu, so she hovers over More and finds it there. She selects "Get started," skips the goals, selects "Continue," and then "Link accounts with Plaid." The "Connect Plaid to Claude" screen lists what Claude will be able to access, and she selects "Continue." In Plaid, the network that connects apps to banks, she chooses her bank, signs in, and shares only her checking account. Back in Claude, she waits for the account to show and selects "Done."

The page displays widgets, which can cover spending, cash flow, accounts, subscriptions, upcoming bills, and short insights from Claude. Since widgets can be added, edited, removed, and reordered, Dana moves upcoming bills to the top. She types "Which subscriptions am I paying for?" on the page. She could instead have selected a suggested question or asked in a regular chat.

A week later she wants Claude to read her savings account at the same bank. She links the bank again and shares both checking and savings. Claude says the bank is already linked, and she chooses "Switch to the new link." The new sign-in replaces the old one, and Claude reads the two accounts shared this time. Had she shared only savings, Claude would have read only savings. Had she chosen "Keep it as it is," nothing new would have been linked.